A construction estimating tool splits work among helper agents for plumbing, wiring and framing. After the wiring helper halts, a follow-up from the lead agent wipes out its running takeoffs, which the developer hadn't seen after similar halts on the lead.

In Claude Managed Agents (beta) with async tools, the helper is a subagent, and its thread has stricter rules than the primary thread. After any stop but the budget, the next message to a subagent's thread ends scripts. It does so only if it comes before the thread goes idle, and a script that waits only on you stays open. The rule doesn't apply to an error that comes as a thread starts to run again.

After such a stop, the server also ends that thread's scripts that it paused because the agent had a lot of unread output.